A `tools/call` response can take more than one shape under Multi Round-Trip Requests, the Model Context Protocol proposal SEP-2322 created on 2026-02-03: it may hold final content, or it may ask the client for more input. An MCP client therefore needs a marker that tells it how to parse the result object. The marker is a new field on `Result` named `resultType`. A result that arrives without it should be read as though it said `"resultType": "complete"`, a default chosen for backwards compatibility.